# Code review: permission rules for Claude Code 2.1.283

A pull request updated a team's Claude Code configuration for version 2.1.283 (September 25, 2026). It contained these deny rules, which block skills by name:

```
Skill(anthropic-skills:reports)
Skill(skill:deploy)
Skill(claude-ai:*)
```

**On line 1.** Approved. Release 2.1.283 changed `Skill(anthropic-skills:<name>)` deny rules to also block the skill when Claude Desktop delivers it as a plugin, so this rule covers `reports` on that route too.

**On line 2.** Approved. The same release made `Skill(skill:<name>)` denies match a skill's alias and its display name, so `deploy` is compared against those as well.

**On line 3.** Please confirm the intent. Version 2.1.282 reserved the name `claude-ai`, and 2.1.283 reverted that reservation. Skills, commands, workflows and MCP servers' skills and prompts with that name load again, and `Skill(claude-ai:*)` is an ordinary prefix rule with no special status.

**Missing: a permission mode.** The team runs on a third-party provider and configures no permission mode. In 2.1.283, interactive sessions on third-party providers or with telemetry off were changed to start in auto mode in that situation. Version 2.1.284 (September 28, 2026) extended the auto mode start to interactive terminal and VS Code sessions on every plan and provider. If another mode is wanted, set `permissions.defaultMode`, which overrides the default.

**Out of scope: blocking a model.** The description asks how to block one model that `availableModels` permits. Skill rules are the wrong tool. The `deniedModels` managed setting, added in 2.1.283, blocks specific models even when `availableModels` allows them.